The `study-plan` skill of the claude-for-legal Law Student plugin from Anthropic asks the student to pick preferred study methods from a multi-select list: MBE practice, essays, flashcards, outlining, drilling and re-reading. The schedule is then weighted toward the methods that the student says they will actually do. The skill also asks how many days off the student takes each week. Its stated view is that rest days matter, that "Over-ambitious plans fail" and that plans scheduling 7 of 7 days fail in week 3.